**If a user ticks three boxes in an elicitation form, how does my MCP server get all three back? I thought responses only carried primitives.**

That was true before SEP-1330, a Model Context Protocol (MCP) proposal created on 2025-08-11. It proposed adding array as an `additionalProperty` type in `ElicitResponse`, so that several selected enum values can be returned to the server. In the proposal's TypeScript definitions, the elicitation result gained string arrays:

```typescript
export interface ElicitResult extends Result {
  action: "accept" | "decline" | "cancel";
  content?: { [key: string]: string | number | boolean | string[] }; // string[] is new
}
```

Your three ticked values fit in `content` as one `string[]`. The SEP shows the design as accepted and leaves out later changes, so consult the current MCP specification for authoritative requirements.